`status_id`, an Open Cybersecurity Schema Framework (OCSF) attribute, is the wrong target for the `status` of an Anthropic Compliance API `org_security_control_attestation_updated` activity, despite the similar name. Any pass or fail value is equally wrong. The reason lies in what an attestation is: a person's statement about a security control, not the result of a check. Under the OCSF 1.6.0 mapping, the value is copied unchanged to `entity.data.status` instead.

```json
{ "entity": { "data": { "status": "completed" } } }
```